**`allowed_domains` validation at session creation and update**

`allowed_domains`, set on a web tool such as `web_search` or `web_fetch` in Claude Managed Agents, gained a consistency check on October 7, 2026. With `limited` networking, creating a session fails with a 400 error if an enabled web tool lists a domain that is not within the environment's `allowed_hosts`. An update that adds such an entry to an existing session fails in the same way. Either of two edits fixes it: add the host to `allowed_hosts`, or delete the entry from `allowed_domains`.